**The Edit tool in Claude Code**

The Edit tool in Claude Code changes a file by exact string replacement. It takes two inputs, `old_string` and `new_string`, and swaps the first for the second. Three checks must pass before the edit applies: read-before-edit, match, and uniqueness. One refusal comes earlier than all three. If a `Read` deny rule in your permission rules matches the path, the Edit tool refuses it, and that refusal also covers creating a new file at that path.